**`unbalanced brackets`**

`unbalanced brackets` is how the recalculation check in Anthropic's xlsx skill reports a formula with a missing `)`. That check runs the workbook's formulas through LibreOffice. A different kind of mistake slips past it: a function given too few arguments, such as the formula below, goes unreported.

```
=ROUND(A1)
```

In that case LibreOffice returns a value, and Excel may offer to repair the file when it is opened.